A person who uses Claude's memory may want a temporary conversation that neither draws on existing memory nor feeds later memory entries. Incognito mode behaves this way. Existing memory goes unused when the chat starts, and future memory entries leave the conversation out. The chat is also absent from chat history, which is part of what makes it an incognito chat rather than a regular one.